A write-up of a resolved incident can start with a plain-language summary of two or three sentences, then state the impact: users affected, how long it lasted, and business impact where that can be quantified. After a timeline kept in UTC come Root Cause, 5 Whys, What Went Well, What Went Poorly, Action Items and Lessons Learned. A header above all this lists date, duration, severity, authors and the status Draft. Anthropic's Engineering plugin defines this structure as the postmortem template of its incident-response skill.